Where can token spending be tuned on all three of Claude Mythos 5, Claude Mythos 5.1 and Claude Mythos 5.2? Among cloud platforms, the full set appears on Microsoft Foundry (hosted on Anthropic) and on both Claude Models on Google Cloud offerings, the Anthropic managed one and the Google managed one. Two platforms have zero Mythos entries: Microsoft Foundry (hosted on Azure) and Claude Platform on AWS. The tuning is done with the effort parameter.